A Claude Max subscription is set by default to renew automatically when each billing period ends. The automatic renewal keeps access to Max features from being interrupted between periods. A subscriber who chooses not to continue with Max is free to cancel the paid plan at any time.